**Does my budget cap include what the session spent earlier?**

*I resume an expensive session in the Claude Agent SDK with `max_budget_usd` set. I figured the old spend would use up the budget immediately, since `total_cost_usd` includes it.*

It won't. The budget option, `max_budget_usd` in Python and `maxBudgetUsd` in TypeScript, measures only what the current `query()` call spends. A resumed call does report the session's earlier spend in `total_cost_usd`, but those restored totals aren't charged against the budget, so the reported figure and the budgeted amount can differ. One more behavior matters in streaming input mode, where a single call carries several user turns: sending `/clear` starts the budget over.